Home cooks on a recipe website get shopping lists that Claude compiles in the background, with no chat box anywhere. Since visitors can't type to the model, the developer figures the product is as good as internal.

Anthropic classifies it as **Customer use**. Any product for people outside the company counts, whether or not it's a promptable offering (one where outsiders prompt the model and get open-ended responses). The data retention exemption, which lets organizations with Legacy zero data retention (Legacy ZDR) use supported Covered Models (those requiring data retention) under Legacy ZDR, therefore doesn't cover it.

Timing matters. Once the Finish setup step of the Enterprise Frontier Safeguards (beta) application sets the product's organization to **Customer use**, she can't undo that herself. Beforehand, she chooses between accepting separate terms and, having no promptable offering, asking her account team or support for the same access without them.